The Claude Compliance API activity `platform_vault_credential_updated` shows that someone changed the settings of a vault credential on the API platform. Vault credentials are what agents use to access external tools. Two IDs locate the credential: `credential_id` and `vault_id`. The optional `updated_fields` array names the settings that the update included, but the values themselves are not recorded.

```json
{
  "type": "platform_vault_credential_updated",
  "credential_id": "vcrd_01HX...",
  "vault_id": "vlt_01HX...",
  "updated_fields": ["display_name", "metadata", "auth"]
}
```